Raw `IO` descriptors work as the `file:` value in `anthropic.files.upload`, but the Anthropic Ruby SDK turns retries off for such a request. The library has no way to determine whether the descriptor points to a file or to a pipe, and a pipe cannot be rewound. The SDK also accepts a `Pathname`, a `StringIO`, or raw file contents for the same parameter.